One reviewer in Demetrius's pull request check is wandering off topic. He can't decide between halting that agent and halting the whole job, and he wants to know what each choice means when he picks the work up again.

The check is a Claude Code dynamic workflow, a script running many subagents, and a resumed run treats the two cases differently. If he stops the whole run, agents that were still working start over on resume, and none is counted as failed.

If he selects the one agent in `/workflows` and presses `x`, that agent counts as failed. A failed agent runs again on resume, and completed agents that started after it failed can run again too. An agent that fails at a usage limit is handled the same way. Stopping the lone reviewer may therefore repeat some finished work later.